Anthropic's guide "The AI investment firm" says everything is recorded. Prompts sent to Claude and the responses it returns go to the firm's compliance archive. The guide names two routes for this: the firm's own cloud logging, or Anthropic's Compliance API. The second route carries a condition, since the Compliance API is available on Enterprise plans.